Renaming and pinning are two ways to keep a claude.ai conversation easy to find. A conversation can be given a new name and pinned in the Claude sidebar, which suits a chat that will be reused over a long period. In Claude Academy's AI Fluency for Scientists (beta), learners rename one conversation "AI Fluency course chat" and pin it, and anyone unsure how to do so is told to ask Claude.